Years of running a trivia-night question generator have left a team with an organization on legacy zero data retention (Legacy ZDR). Their admin follows a colleague's steps for using an AWS KMS key, selects a workspace, and finds no field for choosing it.

For customer-managed encryption keys (CMEK) on Claude Platform, Legacy ZDR organizations have two extra clicks on the Claude Console's Data retention page. With the workspace selected in the top dropdown, choose **Standard data retention**; only then does **Encryption key** show up. Pick the key and click **Save**, then click **Accept** on the data retention terms. Attaching also involves ticking the CMEK documentation checkbox and clicking **Confirm**.

The key stays on that workspace for good, with no removal or replacement, and its deletion makes the protected data unrecoverable by Anthropic.